**Why a three-year financial table needs four years of data**

Year-over-year growth compares a year with the one before it, so showing growth across three displayed years calls for a fourth, earlier year. Claude is therefore told to retrieve 4 fiscal years of financials, show 3, and keep the oldest year only for the growth calculation. Segment revenue follows similar logic: 2 fiscal years are retrieved so that each segment's growth can be computed. Both rules come from Query 2 in the IB/M&A reference of the tear-sheet skill, part of S&P Global's partner-built plugin in the anthropics/financial-services repository.